IronFlock is a plugin listed in the Claude marketplace. Its job is to connect Claude to IronFlock in the cloud, and the connection is made through browser sign-in, meaning the user signs in to IronFlock from a web browser. Once that cloud link is in place, Claude can work with IronFlock devices, apps, alarms, logs and project data.